Because Anthropic offers no embedding model, a Claude developer evaluates outside providers, and a few questions guide that evaluation. Was the model trained on plenty of data, and on data close to your subject? More data or more relevant data generally yields better in-domain embeddings, a factor called dataset size and domain specificity. How quick are lookups, and what is the end-to-end latency? That is inference performance, especially important at large production scale. Can the model keep training on private data or be specialized for a narrow domain? That is customization, which can help with unique vocabularies.